# Missing connectors and failed calls in business-pulse: a comparison

The business-pulse skill in Anthropic's Small Business plugin assembles a report, the pulse, from many connectors at once. It tells Claude to send every data call in one tool-call batch, and a complete pulse typically takes 8–15 parallel calls. The skill treats a connector that is absent differently from a call that fails.

| Situation | What Claude does |
|---|---|
| An optional connector is not available | Leaves its section out entirely |
| One call in the batch errors | Lets the other calls proceed normally and lists the failed source under "Sources unavailable" at the bottom of the pulse |
| The Gmail call errors | Skips the Watch List silently, adds "Gmail unavailable" to the appendix, and keeps the error out of the pulse body |

The first row covers Commerce (Shopify), Fulfillment (Square), Payroll (Gusto), Ads (TikTok Ads), Card spend (Ramp / Expensify), Signatures (DocuSign), RingEx Chat and Customer Support (Zoho Desk). Each appears only when its connector is available.

Gmail has its own rule because its authentication can be flaky. The Watch List is the section of urgent and time-sensitive mail threads, which can also be fed by Microsoft 365.

One rejected request can be avoided by shaping the call correctly. Zoho Desk's `getTickets` does not accept an `include` parameter, so extra fields must be requested with `fields`. The skill calls `getTickets` with `status`, `priority` and `sortBy=recentThread`, or uses `getTicketsMetrics`, in order to count open tickets and to name any ticket unresolved for more than 48 hours and any with priority High.